While estimating costs for a phone-repair troubleshooting chat, a developer worries about the one-reply hints that the app inserts, such as "the customer's screen is cracked, so avoid long lists." A chat may run for dozens of turns. Do old hints return or keep adding to the bill?

If the hints are turn-scoped system messages in the Claude Messages API, they do neither. These are `role: "system"` messages with `"clear_at": "next_user_message"`, a beta feature that requires the header `mid-conversation-system-clear-at-2026-08-21`. Once any later `user` message exists, the hint is cleared. From that request onward, on every request, it renders nothing to the model and costs no input tokens.

Cleared does not mean removed. The entry keeps its place in the `messages` array as part of the conversation history, and the app resends it verbatim each time instead of dropping or rewriting it.